Priyanka runs platform security at a logistics company. A colleague pasted the ID of one trusted identity provider into a ticket and asked her to confirm how it is configured. She has the ID and wants the record for that single provider.

The Claude API's Get Federation Issuer endpoint, part of the beta organization API, does this. A federation issuer is an external OIDC identity provider that the organization has registered as trusted. The endpoint retrieves one issuer by its ID:

```
GET /v1/organizations/federation_issuers/{federation_issuer_id}
```

Priyanka puts the `fdis_...` ID from the ticket into the path and gets back a `BetaFederationIssuer` object describing that provider. The request needs an OAuth access token with the `org:admin` scope, because Admin API keys are not accepted on this endpoint.